**Q: Rust SDK for Claude: how do I get the status code when a request fails?**

Match on the error. When a call through the Anthropic Rust SDK (the public beta `anthropic` crate) fails, it returns an `anthropic::CallError`. Its `Api` variant holds an error that the Claude API returned, and `status()` on that inner value gives the status:

```rust
use anthropic::CallError;

match client.messages().create(params).await {
    Ok(message) => println!("{}", message.text()),
    Err(CallError::Api(e)) => eprintln!("the API returned status {}", e.status()),
    Err(e) => eprintln!("{e}"),
}
```

In this snippet `client` is an `anthropic::Client` and `params` is a `MessageCreateParams`. The final `Err(e)` arm is a catch-all for every failure that isn't an API error, and it can print the error directly.